# Configuration review: keeping the Claude Science sandbox on for remote control

**Proposed change.** An Owner on a Team or Enterprise plan wants Claude Science code on the lab cluster to stay in its sandbox, which limits the files and sites that code can reach. The Owner plans to save only this entry in **Organization settings > Claude Code > Managed settings**:

```json
"remoteTools": { "allowWithoutSandbox": false }
```

**Comment 1: the entry is right.** Members who connect a machine with remote control (Claude Code 2.1.347 or later) are allowed by default to turn the sandbox off, and also to let Slurm jobs run outside it. This one entry blocks both.

**Comment 2: do not save it alone.** Whatever is saved in Managed settings replaces most of the Claude Code settings that the organization deploys to devices. Copy those settings in alongside the new entry.

**Comment 3: verify the block.** This is the command that members use to drop the sandbox:

```bash
~/.local/bin/claude remote-control --only-plugins claude-science --dangerously-skip-sandbox
```

After the block takes effect, the command stops, and its message starts with "Your admin doesn't allow".

**Comment 4: know the scope.** The entry governs members who connect with remote control. Shell commands over SSH run with no sandbox, and SSH has its own **SSH** setting in **Organization settings > Claude Science**. In organizations with customer-managed encryption keys (CMEK) and in HIPAA organizations, Claude Science cannot use remote control at all.